Dictation on Claude Mobile, the speech-to-text prompt feature in Claude for iOS and Android, is currently available in 12 languages: English, French, German, Hindi, Italian, Japanese, Korean, Portuguese, Russian, Spanish, Turkish, and Ukrainian. Support for the 11 languages in that list other than English is in beta.